World Wide Technology (WWT) began using Claude in February 2026, and its engineers were the first to adopt it. According to Anthropic's case study on the company, Claude Opus 4.5 had by then already changed what WWT's engineers expected from AI-assisted development. WWT built an AI-native engineering summit around that model.